`setup-pulseaudio.sh` is the bash script in the Zoom plugin's Linux transcription bot guide (anthropics/knowledge-work-plugins) that configures PulseAudio for headless operation in the bot's Docker container. It starts the PulseAudio daemon, then loads `module-null-sink` twice with `pactl`, once to create a virtual speaker and once to create a virtual microphone.

```bash
#!/bin/bash
# Start PulseAudio daemon
pulseaudio --start --exit-idle-time=-1

# Create virtual speaker
pactl load-module module-null-sink sink_name=virtual_speaker

# Create virtual microphone
pactl load-module module-null-sink sink_name=virtual_mic

echo "PulseAudio configured for headless operation"
```